cURL's `--aws-sigv4` option signs a request to Claude in Amazon Bedrock (the `bedrock-mantle` endpoint) with AWS credentials. For `us-east-1`, its value is `aws:amz:us-east-1:bedrock-mantle`. The `-u` option carries the access key and secret, and three headers accompany a JSON body of `model`, `max_tokens`, and `messages`:

```bash
curl https://bedrock-mantle.us-east-1.api.aws/anthropic/v1/messages \
  --aws-sigv4 "aws:amz:us-east-1:bedrock-mantle" \
  -u "$AWS_ACCESS_KEY_ID:$AWS_SECRET_ACCESS_KEY" \
  -H "x-amz-security-token: $AWS_SESSION_TOKEN" \
  -H "content-type: application/json" \
  -H "anthropic-version: 2026-10-21" \
  -d '{
    "model": "anthropic.claude-opus-5-5",
    "max_tokens": 1024,
    "messages": [
      {"role": "user", "content": "Hello, Claude"}
    ]
  }'
```